# Administering Claude Code from claude.ai

Much Claude Code policy travels to developer machines as managed settings, but several decisions are made on claude.ai admin pages instead.

**Cloud sessions.** Claude Code cloud sessions, which require a Claude subscription, have their own admin surfaces. On the Cloud environments page, Owners create organization-shared environments. Each one sets the network access level, the environment variables, and the setup script for members' cloud sessions. The same page lets Owners turn off personal environments. Picking the organization's default environment is a separate step, done by an Owner at claude.ai/admin-settings/claude-code. Whether Projects are on or off for the organization is an Owner's choice on the Projects page.

**GitHub links.** Team and Enterprise plans have a page at **Organization settings > Git providers** (claude.ai/admin-settings/source-control) that lists the GitHub organizations linked through the Claude GitHub App. The links are not specific to one product, since Claude Code, Claude Tag, and Claude Security all share them. A person needs an Owner role or the Claude Ship Admin permission in the Claude organization to open the page.

**The starting model.** On a Claude Enterprise plan whose members sign in through claude.ai or the Anthropic API, admin settings include an organization default model. New Claude Code sessions begin on that model, yet a member remains free to change it. An override can be turned on to return members to the default. Narrowing the set of models they can choose takes a different control, organization model restrictions. Neither control applies to sessions on Amazon Bedrock, Google Cloud's Agent Platform, Microsoft Foundry, or Claude Platform on AWS.